Two different failures lead a Claude Managed Agents (beta) session to the same idle. In one, the agent's turn hits an error and uses up its retries. In the other, the error allows no retry at all, as with a billing failure. Neither tells you that workflow runs, which execute agent-written multi-agent programs in the background, have stopped, since one might still be going. Both failures appear on `session.status_idle` under the stop reason `retries_exhausted`.